Whether code was accepted or rejected is one example of usage data that Anthropic gathers. Conversation data associated with that usage is gathered as well, along with whatever a user submits by way of the `/bug` command. Anthropic groups these three categories under the term feedback, and it collects them when developers use the Claude Agent SDK.